**Q: "Department KPIs" level in Anthropic's investment firm guide: what is it, and what gets a firm past it?**

"Department KPIs" is the third level on the AI maturity curve in Anthropic's guide "The AI Investment Firm". Departments at this level rebuild their workflows as plugins or managed agents, each tied to a KPI (key performance indicator). Claude does the work and a person checks it. Moving up takes two things. First, the evals, meaning evaluations built from the team's real work, have to show that the agent meets the owner's standard. Second, governance has to cover who publishes skills, what data each workflow reaches, and who owns the results. The level above is "Core business processes".